Three engineers at a public aquarium are debating where the private key that signs their server certificate should live once Claude in claude.ai can use their tank-monitoring MCP server.

In a Claude Enterprise MCP tunnel deployed with Docker Compose, the proxy (`mcp-proxy`) needs a server certificate from a certificate authority (CA) that the tunnel trusts. The team goes through the options in this order and stops at the first that fits:

1. **Your own server certificate**, when the CA key must stay out of the deployment. They create a dedicated CA, then issue and renew the certificate.
2. **Your own CA**, when the deployment can't have a setup token or access to `api.anthropic.com`.
3. **Setup token**, when neither of the others fits.

Only the first keeps the CA key outside. The second and third both place it in the deployment. The team then tells the Owner whether a setup token is needed.